**Q: The MCP Apps skill is installed. I assume I need a special command or its exact name to trigger it?**

A plain request is enough. With the `create-mcp-app` skill installed, describe the app you want to your AI coding agent:

```
Create an MCP App that displays a color picker
```

The agent recognizes that `create-mcp-app` is relevant and loads its instructions. It then scaffolds a complete project with server, UI, and configuration files. This follows from how skills work: they are folders of instructions and resources that the agent loads when relevant to the task. The result is an MCP App, an interactive UI application for the Model Context Protocol.